A workspace spend limit is the tool for capping what one project spends in a Claude Console organization linked to a Claude Max, Ultra, or Team plan. The project gets its own workspace, and the limit is set on that workspace. The cap is useful because all usage of the covered products in the organization (the Claude API, Claude Managed Agents, the Claude Agent SDK, and the playground) draws from the same credit balance.